**`parse_str()` and `http_build_query()` in anthropic-sdk-php reviews**

`parse_str()` and `http_build_query()` are PHP functions that can alter a query string. `parse_str()` renames keys such as `page.token`, and both functions change how arrays and values are encoded. For that reason `REVIEW.md` in the anthropics/anthropic-sdk-php repository has reviewers report as "Important" a new use of either function on a query string that the Anthropic SDK for PHP passes on.